# Claude for higher education: an overview of the Claude Academy collection

Claude Academy groups some of its learning material into collections, and one of them, Claude for higher education, is meant for colleges and universities. Its purpose is to build AI fluency across a whole campus. The collection gathers three kinds of material: courses, guides, and workflows.

Four audiences are addressed. Faculty, students, and researchers are the first three. The fourth is the teams that bring Claude to their institution, the people responsible for introducing it on campus.

Newcomers are pointed to a group of courses under the heading "Start here." That group has three entries:

1. **AI Fluency for educators**
2. **AI Fluency for students**
3. **Claude 101**

The first two carry their intended audience in the title. The third, Claude 101, is organized around the product itself. It teaches people to use Claude for everyday work, opening with the first conversation and effective prompting, then moving on to projects, artifacts, skills, and connected tools.

A professor, an undergraduate, and a member of a campus rollout team can therefore all open the same collection. The professor and the undergraduate each find an AI Fluency course written for their role, and any of the three can turn to Claude 101 for practical instruction in working with Claude.